**Saving plugin data after a marketplace is replaced in Claude Code**

When an organization swaps a plugin marketplace for a new one with an identical name, Claude Code relocates the data directories of the old marketplace's plugins. The retention clock starts on the date of that move, and lowering `cleanupPeriodDays` in project settings won't shorten it. The cleanup sweep eventually deletes the directories, so move any you need to another location first. You'll find them in `~/.claude/plugins/data/.set-aside/`.